**A proxy port committed to the repository has no effect**

Priya, a tech lead, adds her team's proxy ports to `.claude/settings.json`, but Claude Code's sandbox ignores them on company laptops.

The keys `sandbox.network.httpProxyPort` and `sandbox.network.socksProxyPort`, which send sandbox traffic to your own proxy, can go in any settings file. Claude Code ignores them in project settings (`.claude/settings.json`) and local settings (`.claude/settings.local.json`) in each of these cases:

- `allowUnsandboxedCommands` is `false` in managed settings, or in `--settings` unless managed settings set it to `true`.
- `strictAllowlist` is on.
- Managed settings or `--settings` deny a domain.

Priya's company denies a domain in managed settings, the settings an organization deploys, which explains the symptom. The fix is to put the ports in user settings (`~/.claude/settings.json`) or managed settings. When `allowManagedDomainsOnly` is set, only managed settings can set either port, so an administrator must make the change.